**ITU-R BT.601 conversion in the Zoom plugin's YUV420 example**

ITU-R BT.601 is the conversion that the partner-built Zoom plugin in Anthropic's knowledge-work-plugins repository uses to turn Zoom Video SDK YUV420 frames into RGB on Windows. The example works in integers. It first offsets the samples, subtracting 16 from Y and 128 from each of U and V, to get C, D and E. It then computes each channel as a weighted sum plus 128, shifted right by 8 bits.

```cpp
int C = Y - 16;
int D = U - 128;
int E = V - 128;

int R = (298 * C + 409 * E + 128) >> 8;
int G = (298 * C - 100 * D - 208 * E + 128) >> 8;
int B = (298 * C + 516 * D + 128) >> 8;
```